**Q: I swapped "card" for "prompt" in the Sonnet 5 system card URL, assuming the two live side by side on Anthropic's website. Did I get that wrong?**

Yes, they are on different hosts. The Claude Sonnet 5 system card, which covers safety evaluations and deployment decisions, is on www.anthropic.com:

https://www.anthropic.com/claude-sonnet-5-system-card

The system prompt that Claude Sonnet 5 uses on claude.ai and the Claude apps is part of the platform.claude.com docs, under `release-notes/system-prompts`:

https://platform.claude.com/docs/en/release-notes/system-prompts/claude-sonnet-5

The names are similar, but one document reports how the model was evaluated and deployed, and the other is the prompt used on claude.ai and in the apps. Bookmark each address separately, since the paths follow different patterns.